Protected health information (PHI) and other regulated data should be kept out of the answers that members give when their admins ask in-product questions about how they use Claude. This guidance covers regulated customers generally, with HIPAA customers among them, and it concerns responses to Claude surveys, which are offered in beta on Enterprise plans and appear as cards in Cowork or chat.